The owner of an online furniture shop is preparing for a planning meeting. He wants to know how much traffic two larger competitors get, which keywords matter for them, who their visitors are, and how his own site compares with its industry.

All four questions match what the Similarweb plugin for Claude says it does. According to its listing in the Claude marketplace, the plugin lets users research any website or app with Similarweb's market intelligence data. The listing names four kinds of work: analyzing competitor traffic, uncovering top keywords, exploring audience demographics, and benchmarking performance across industries. It says all of this happens through simple prompts, so after adding the plugin to Claude, the shop owner would put each question into a prompt that names the site he means.